The J.P. Morgan Asset Management (55ip) connector for Claude is used to evaluate the potential tax implications of transitioning a client portfolio. Its marketplace listing describes a transition as moving a client's existing holdings into a new or recommended investment strategy. An advisor with a proposed transition in hand can use the connector to explore what that move could mean for taxes. The capability is available to existing 55ip clients only.